A scheduled task can supply a custom widget in Claude for iOS (beta on Pro, Max, and Ultra) with an app's content, and a widget fed this way, or by a chat, doesn't ask for access. The task can use most apps connected to Claude, including ones connected later. Deleting the task stops new content. Deleting the widget removes its content from the widget, though copies may remain elsewhere, for example in the chat where it was made.